The secrets vault at a construction firm already holds a Claude credential beginning with `sk-ant-admin01-`, so the developer of a project-staffing tool reuses it to fetch the firm's organizations and roles. Every request comes back 403 Forbidden.

That prefix marks an Admin API key, and the Compliance API refuses Admin API keys on its organization, user, role, group, and settings endpoints. These endpoints, which expose the directory of a Claude Enterprise organization, accept one key type only: a Compliance Access Key, which begins with `sk-ant-api01-`.

The fix is a new credential. Create the Compliance Access Key in claude.ai, or at admin.claude.com if the parent organization is enrolled in Centralized Management, and send it in the `x-api-key` header. Give it the `read:compliance_org_data` scope, and add `read:compliance_user_data` for the user, user-preference, and group-member endpoints.